**An application with its own retry logic, using the Python SDK**

A job queue that already resends failed work may not want the Anthropic Python SDK to add its default of 2 retries on top. Creating the client with zero retries disables them for all requests:

```python
from anthropic import Anthropic

client = Anthropic(max_retries=0)
```

A particular call outside the queue can still ask for more persistence:

```python
client.with_options(max_retries=5).messages.create(
    max_tokens=1024,
    messages=[{"role": "user", "content": "Summarize today's jobs."}],
    model="claude-opus-5-6",
)
```

Both snippets use one option, `max_retries`, once per client and once per request.